A used equipment dealer likes paper. He wants something on the desk to work from while dialing, with room to jot down how each conversation went.

The `call-list` skill in Anthropic's Small Business plugin gives him both a chat summary and a printable page. In chat it presents the ranked call list with talk tracks, then proposed calendar blocks for confirmation, then follow-up drafts, asking which to send. Alongside that summary, never replacing it, the skill renders a CALL SHEET artifact in the house style defined in `../../shared/artifact-style.md`. The sheet has print-friendly rows, one per lead, each with the call goal, two or three short talking points and a blank outcome line to scribble on. Because it is a work sheet and not a dashboard, it has no stat tiles or charts.